**Should you submit the example `expense-reports` plugin?**

No. If you learned the Claude plugin format by building the `expense-reports` demonstration, treat it as practice and create a separate plugin whose name, skills, and connector are yours. A demonstration isn't something other people will use, and a name already listed by another organization gets refused. Those are the two reasons it doesn't belong in Anthropic's directory.